**Code review question: my agent's top-level Claude call retries on another model when it's refused. A teammate says the subagents and the summarizer call inside one of our tools need the same thing. Overkill?**

Your teammate is right. On Claude Platform, fallback (sending a request that a safety classifier refused to another model) has to cover every request path. Subagents each need their own fallback, and so do model calls made inside your tools, such as that summarizer. The same goes for retry handlers and background workers.

A missed path is easy to overlook because a refusal returns HTTP 200 with `stop_reason` set to `refusal`, which error handlers and automatic retries don't catch. List every place your code calls a Claude model and confirm that each one has fallback.